**Briefing: JetBrains and frontier AI, as described by its CTO in August 2026**

*The document.* On August 13, 2026, Anthropic published an interview on claude.com under the title "Securing the frontier: How JetBrains evaluates and deploys Claude Fable 5." The interviewee is Vladislav Tankov, introduced both as JetBrains Agent Systems CTO and as CTO at JetBrains. He discussed three subjects: how his team evaluates new models, when it chooses Claude Fable 5, and how he thinks about safeguards and data retention.

*The company.* JetBrains makes developer tools, among them IntelliJ IDEA, PyCharm and the Kotlin programming language. The article puts its reach at more than 12.5 million active users and 88 of the Fortune Global 100.

*What had changed.* Tankov, who had spent 10 years at JetBrains at the time of the interview, said the company was among the very first customers of LLM providers. Even so, there had been AI skeptics both inside the company and among its customers. Over the preceding year, he said, that gave way to the view that AI is here to stay, which he called a big and foundational change in the technology industry. His summary was blunt: "Literally every skeptic in the company has changed."

*What he expects next.* JetBrains assumes that the providers' underlying models will keep gaining capability. Tankov argued that the priority now is a kind of "cockpit" for software development, meaning a space where agents and people collaborate and where people manage the development process. He sees an opportunity for JetBrains to build the next generation of products across the agentic software development lifecycle that powers that cockpit. His forecast had three parts: developers will ship more and better code with agents, non-technical roles will play a larger part in creating software, and organisations will get governance and clarity on return on investment.